Until your scripts or Terraform configuration write a Claude Tag value again, a person's later edit to that value can remain in effect. A typical case: the automation, using the beta Claude Tag API available only to Claude Enterprise organizations, disables Claude in a channel, and a colleague re-enables it from claude.ai. Claude stays enabled there until the automation sets the value once more. This is how things work while Claude Tag read-only mode, the setting that limits manual changes, is off.